**Q: If my Claude Managed Agent's first draft of a CSV export is wrong, do I need my own loop that checks it and asks for another try?**

Not if you start the session with an outcome. Send `user.define_outcome` with a rubric as the kickoff event, and the harness (the hosted agent loop that Anthropic runs) grades the work against the rubric and keeps iterating until the rubric passes.

Your effort goes into the rubric instead. Write criteria that are explicit and can each be graded independently. "A good report" gives the grader nothing to check, while "a CSV with a numeric `price` column per SKU" does. Treat the first rubric as a starter and tune it. This kickoff suits a job with one deliverable, and it is sent instead of a `user.message` kickoff, never alongside one.